**Q: We're a small group and I'm the first to set up Legal Builder Hub. I didn't have a list of skill registries to upload. Is there a way to show my colleagues which sources I ended up trusting?**

Yes. When the user hasn't uploaded a registry list, the legal-builder-hub cold-start-interview skill tells Claude to make an offer after the five profile questions: write up your watched registries (the GitHub sources of community skills that you follow) and your update preferences as a standalone policy note. The note holds the same content that is saved to your profile, formatted for sharing, so a teammate or a new builder can see which sources you trust and how you want updates handled. It's an offer, so you decide whether to accept.